**Worked example: following a request through the frontend-design skill**

Suppose a user asks Claude to build a web page while the frontend-design skill is available. This Skill, a SKILL.md file of custom instructions, appears as an example in Anthropic's November 19, 2025 article on creating Skills. Its name and description read:

```
name: frontend-design
description: Create distinctive, production-grade frontend interfaces with high design quality. Use this skill when the user asks to build web components, pages, or applications. Generates creative, polished code that avoids generic AI aesthetics.
```

**Selection.** Anthropic says Claude compares a request with skill descriptions using semantic understanding, so contextual relevance decides the outcome and keyword matching does not. Another skill could activate alongside this one if it addressed a different aspect of the request.

**Context.** Before coding, the instructions have Claude consider purpose (the problem solved and the people using the page), tone, constraints (framework, performance, accessibility) and differentiation (the one memorable thing). Claude is then to commit to a bold aesthetic direction.

**Type and color.** A distinctive display font is to be paired with a refined body font, and generic fonts like Arial and Inter are to be avoided. CSS variables provide consistency, and dominant colors with sharp accents are preferred to a timid, evenly distributed palette.

**Exclusions.** Roboto, system fonts, purple gradients on white backgrounds, predictable layouts and cookie-cutter design are among the generic AI-generated aesthetics the skill forbids. If the user later asks for other designs, themes, fonts and aesthetics should vary, never converging on a common choice such as Space Grotesk.

**Output.** The result should be working code, for example HTML/CSS/JS, React or Vue. The skill wants it production-grade and functional, striking and memorable, cohesive in point of view, and refined in every detail.